**Q: Now that the Claude API can store conversations in message threads, I can delete my chat history table, correct?**

A: No, keep it. Message threads (beta) let the API hold a conversation so that later requests carry only new messages, but a thread is best-effort and expires quickly, so your application needs its own copy. That copy is what you recover from. When a thread is gone, a later request returns a 404 error whose `error.details.error_code` is `thread_not_found`. Handle that case by sending the full conversation again and starting a new thread. Build the fallback in from the start, since it will be needed: plan for expiry 5 minutes after the last response that the API stored, and every thread is deleted no more than 1 hour after its last use.